Tomasz, a backend developer, lets a coding agent write much of a payments service. The agent wants to pull in a package he has never heard of, and he isn't sure the code it generated yesterday is safe either.

Mend AppSec MCP, from the Claude marketplace, brings security into AI-assisted development workflows like his. Its listing describes four things a developer can use Claude to help with. Tomasz can have Claude help validate the AI-generated code. He can check a library before the agent installs it. When Mend.io has already detected a finding in his service, he can investigate it in Claude. He can then work through remediation there too.

That remediation draws on the security context Mend already has about his application, so the fix is worked out with what Mend knows about the code he is changing.